**How to read a Messages API response**

A call to the Claude Messages API returns a message object. Sending "Hello, Claude" to Claude Opus 5.6 (`claude-opus-5-6`) can produce this JSON:

```json
{
  "id": "msg_01XFDUDYJgAACzvnptvVoYEL",
  "type": "message",
  "role": "assistant",
  "content": [
    {
      "type": "text",
      "text": "Hello!"
    }
  ],
  "model": "claude-opus-5-6",
  "stop_reason": "end_turn",
  "stop_sequence": null,
  "usage": {
    "input_tokens": 12,
    "output_tokens": 6
  }
}
```

1. Check `stop_reason`. In this example it is `"end_turn"`. When the value is `"refusal"`, the response carries an extra `stop_details` object that names the policy category behind the refusal. Every model includes it on refusals.
2. Treat `content` as an array of blocks, each with a `type`. A request may give `content` as either a plain string or an array of blocks, but a response uses the array form.
3. Look beyond the text. The array can also hold `thinking` and `tool_use` blocks. If the conversation continues, send the whole array back unchanged as an `assistant` message. During tool use those blocks must be returned just as they arrived.
4. Read `usage` for token counts. Here `input_tokens` is 12 and `output_tokens` is 6.

The other fields describe the message itself: `id` identifies it, `type` is `"message"`, `role` is `"assistant"`, `model` names the model, and `stop_sequence` is `null` in this example.